Some Claude API responses, a downloaded file being one example, are not necessarily JSON that should be parsed. For those, the Anthropic Java SDK defines methods that hand back the response in binary form. The return type of such a method is `com.anthropic.core.http.HttpResponse`, as this download through an `AnthropicClient` named `client` shows:

```java
HttpResponse response = client.files().download("file_abc123");
```